A museum's collections assistant, Tobias, uploaded a catalogue spreadsheet so that an agent could tidy its entries. The agent's instructions point at a folder, and the agent can't find the spreadsheet there. He needs to learn where it actually lands.

In the Anthropic Terraform provider, the `anthropic_beta_deployments` data source lists Claude Managed Agents deployments along with the resources attached to their sessions. For an uploaded file, the entry `items.resources.file` exposes two read-only strings. `file_id` is the ID of a previously uploaded file. `mount_path` is the mount path in the container, and it defaults to `/mnt/session/uploads/<file_id>`.

Under the default, then, the last part of the path is the file's ID. Tobias looks up his deployment, matches `file_id` to his upload, reads `mount_path`, and corrects the location in the agent's instructions.